# Valuation Analysis in the Initiating-Coverage Skill

The initiating-coverage skill in the equity-research plugin of Anthropic's financial-services GitHub repository builds an equity research initiation report in five separately requested tasks. The third of these, Valuation Analysis, values the company with three methods: a discounted cash flow (DCF) analysis, comparable companies, and precedent transactions where those are applicable. Claude loads its detailed instructions for this step from `references/task3-valuation.md`.

Everything in the valuation rests on the Excel financial model built in Task 2. From that model Task 3 needs five years of projected free cash flow (unlevered FCF serves as the DCF input), revenue projections, EBITDA projections and terminal-year metrics. When Task 2 is unfinished, the skill instructs Claude to stop immediately, tell the user that Financial Modeling has to be completed first, and refrain from creating placeholder valuations.

The finished work is a written analysis of 4-6 pages together with new Excel tabs. It contains the DCF with sensitivity tables, a set of 5-10 peer companies with a statistical summary, precedent transactions if applicable, and a valuation football field. It also gives a price target, a BUY, HOLD or SELL recommendation, the percentage upside and 3-5 key catalysts. The repository's README states that such outputs are drafts for review by a qualified professional.

Several shortcuts are ruled out. The comps table has to show the maximum, 75th percentile, median, 25th percentile and minimum. The sensitivity tab has to span multiple scenarios for the weighted average cost of capital (WACC) and for terminal growth. The price target has to be researched and justified with a specific methodology. Claude may neither skip the comparable company analysis nor produce a simplified DCF that lacks sensitivity analysis.